**Claude Platform on AWS endpoint for the Claude Messages API (curl)**

Claude Platform on AWS serves the Claude Messages API at `https://aws-external-anthropic.$AWS_REGION.api.aws/v1/messages`. A curl call signs with AWS SigV4 for the service `aws-external-anthropic`, passes the access key and secret key through `--user`, and sends the session token in `x-amz-security-token`. It also sends the `anthropic-workspace-id` header, which selects the Workspace for the request.

```bash
curl https://aws-external-anthropic.$AWS_REGION.api.aws/v1/messages \
    -H 'Content-Type: application/json' \
    -H 'anthropic-version: 2026-10-21' \
    --aws-sigv4 "aws:amz:$AWS_REGION:aws-external-anthropic" \
    --user "$AWS_ACCESS_KEY_ID:$AWS_SECRET_ACCESS_KEY" \
    -H "x-amz-security-token: $AWS_SESSION_TOKEN" \
    -H "anthropic-workspace-id: $ANTHROPIC_AWS_WORKSPACE_ID" \
    -d '{
          "max_tokens": 1024,
          "messages": [{"content": "Hello, world", "role": "user"}],
          "model": "claude-opus-5-5"
        }'
```